**Not now** is the declining answer in the prompt that Claude Desktop, on macOS 14 or later, shows when a folder connected to a cloud session has been renamed or moved. After you click it, that session won't use the folder until you connect it again. The refusal isn't necessarily the last time you see the question, since Claude Desktop can ask again after you restart the app.